Belonging to a K-12 school or district removes one migration option in Claude Managed Agents (beta). So does having HIPAA readiness turned on, being on Claude Platform on AWS, or being on Claude Models on Google Cloud (Anthropic managed). These conditions are checked against the organization that runs the session. If even one holds, Claude API calls that rely on another organization's credentials have to leave the sandbox. The option that such an organization lacks is the trusted organizations list, which would otherwise let those credentials work inside its sandboxes.